Four conditions must hold before a company building on Claude tells a customer that their traffic has zero data retention (ZDR). Access has been turned on, the customer's eligibility is recorded, their user profile is marked as eligible, and their requests have been moved. The last two happen in that sequence once access is on, with marking first and the move to the ZDR workspace second.